**Claude apps gateway: managed settings data flow**

Managed settings in Claude apps gateway travel from your gateway YAML to the Claude Code CLI on developers' machines. Some of them can still reach Anthropic when your prompts do, because Claude Code sends them to the model. Examples are permission rules, auto mode settings, and instructions in the `claudeMd` key. Whether your prompts reach Anthropic depends on the upstreams (model request destinations) that the gateway is configured with.